**Sending images to Claude with the TypeScript SDK**

Vision requests in the Claude API go through the same `client.messages.create` call as text requests. The difference lies in the user message: its `content` becomes an array of content blocks, one with `type: "image"` and a `source` object, and one with `type: "text"` that carries the question.

The `source` object tells the API where the picture comes from. With `type: "url"`, it points at an image reachable at a web address. With `type: "base64"`, the image data travels inside the request itself, which suits a file on local disk.

The URL form needs only the address:

```typescript
import Anthropic from "@anthropic-ai/sdk";

const client = new Anthropic();

const response = await client.messages.create({
  model: "claude-opus-5-6",
  max_tokens: 16000,
  messages: [
    {
      role: "user",
      content: [
        {
          type: "image",
          source: { type: "url", url: "https://example.com/image.png" },
        },
        { type: "text", text: "Describe this image" },
      ],
    },
  ],
});
```

The base64 form carries two fields besides `type`. The `media_type` field names the format, here `"image/png"`, and `data` holds the encoded string:

```typescript
import fs from "fs";

const imageData = fs.readFileSync("image.png").toString("base64");

const content = [
  {
    type: "image",
    source: { type: "base64", media_type: "image/png", data: imageData },
  },
  { type: "text", text: "What's in this image?" },
];
```

In both forms the outer block type is `"image"`. The words `"url"` and `"base64"` belong one level down, in `source.type`.